Requests to Claude Duet, a proactive agent, can grow through three levels: a task, a routine and a long-standing goal. A webinar shows the progression.

- **Task:** "Write the webinar invite."
- **Routine:** "Send me the sign-up count each morning."
- **Goal:** "Help me get 200 webinar sign-ups by May 6. Draft a plan for the materials, promotion, and follow-up. Check the count each morning, and if it's low, work out what to try next."